The time-alignment reference of the `root-cause-capa` skill in Claude for Manufacturing says four plant systems recording one event will disagree about when it happened. The historian often records UTC, is often zone-naive (no timezone attached) and is sampled at high frequency. The MES (manufacturing execution system) usually keeps local plant time, attributed to a shift rather than a clock. The ERP (enterprise resource planning system) is local but posted at transaction time rather than event time. The maintenance system shows whenever the technician entered it, which may be hours later or the next morning.